An online shop has a returns-handling agent with its own prompt, its own model and a connection to the warehouse system. The team copied that prompt into their main support agent, and now the two versions drift apart.

Claude Managed Agents (beta) lets the support agent use the existing agent as a predefined agent: one that was already created and is then listed in the `multiagent` block. It keeps its own configuration, meaning its model, system prompt, tools, MCP servers, and skills. Nothing has to be copied into the support agent.

```json
{
  "multiagent": {
    "type": "multiagent_20261001",
    "subagents": {
      "type": "enabled",
      "predefined_agents": [{ "type": "agent", "id": "agent_01J8XkN5uT3vHpLqRfWdY2" }]
    }
  }
}
```

The ID is that of the returns agent. Listing an agent in `workflows.predefined_agents` instead makes it usable by workflows, the background programs that run many agents. The `multiagent_20261001` type is unavailable on Amazon Bedrock.